The `session_id` field of `ConversationResetMessage`, emitted by Python Agent SDK 0.2.137 or later when a conversation is replaced without ending the connection, is the ID of the session that was reset. `new_conversation_id` is an opaque identifier for the fresh conversation, and it is separate from the new session's ID. To get the new `session_id`, read it from the `ResultMessage` (the final result message) of the `/clear` turn.

```python
@dataclass
class ConversationResetMessage:
    new_conversation_id: str  # opaque, separate from the new session_id
    uuid: str
    session_id: str  # the session that was reset
```